# Checklist for authors of browser and desktop drivers

A driver is the code that operates the browser or desktop for the beta browser and computer toolsets in the Anthropic Python and TypeScript SDKs. Work through these items before you ship one.

1. **Confirm that you need to write it.** The SDK ships without a browser, a desktop, a ready-made driver or a URL policy, so all four come from you. A partner integration may already provide a driver; implementing your own is the alternative.

2. **Know the async class names.** For async Python code, the classes are `BetaAsyncAbstractBrowserToolset20260801` for the browser and `BetaAsyncAbstractComputerToolset20260801` for the desktop.

3. **Validate the state report yourself.** The browser's state report comes from the `_browser_state` method in Python or `browserState` in TypeScript. The SDK verifies neither that tab IDs are unique nor how many tabs exist, and it doesn't always verify that one tab is active. A report that violates those rules is rejected by the API, so catch the problem in the driver.

4. **Size desktop images before returning them.** Computer toolset images pass through the SDK unresized. One that exceeds the model's limits is rejected by the API.

5. **Intercept network traffic.** Your URL policy covers `navigate` calls only. A page's own requests are invisible to it, and so is a page that opens by another route, such as a redirect or a link Claude clicks. Blocking those is the driver's job.